**Our Claude Haiku 5.5 deployment in Microsoft Foundry runs as Hosted on Anthropic. What order of operations gets it onto Hosted on Azure?**

There are three steps, and they work the same way in the opposite direction.

1. Create a new deployment of the model's other hosting version, here the Hosted on Azure version of Claude Haiku 5.5.
2. Change the application so that its `model` parameter carries the new deployment's name.
3. Once traffic has moved over, delete the old deployment.

Check two things first. Not every model has both versions: Claude Haiku 5.5 does, while Claude Opus 5.6 is only hosted on Anthropic. Deployments hosted on Azure also lack some features, such as code execution and the Files API, and requests that use them return `400 Bad Request`.